`bands.yaml` is the example response-tier config in Anthropic's AI-native SDLC playbook (Louis Claxton, August 21, 2026). It belongs to the closing-the-loop play in Stage 6, Maintain, where a deterministic script watches a metric and invokes Claude when the metric breaches a control band. This example monitors CI test failure rate against a rolling 30-day baseline using Western Electric rules:

```yaml
metric: ci_test_failure_rate
baseline: rolling_30d
rules: western_electric
tiers:
  1sigma: { action: log }
  2sigma: { action: diagnose,
            tools: "Read,Grep,Bash(gh run view *)" }
  3sigma: { action: propose,
            routes: [pull_request, runbook:rollback-deploy] }
```

The script only logs at 1σ, Claude diagnoses read-only at 2σ, and at 3σ Claude may open a pull request or trigger the rollback runbook.